A close, working substitute beats a font that silently fails to load, says the style guide of Anthropic's small-business plugin, which describes Google Fonts as the only host the Artifact sandbox permits. When a business's own typeface isn't available there, skills leave the sandbox's CSP alone and keep the house fonts, Zilla Slab, Public Sans and IBM Plex Mono:

```css
--font-display: 'Zilla Slab', Georgia, 'Times New Roman', serif;
--font-body: 'Public Sans', -apple-system, BlinkMacSystemFont, sans-serif;
--font-mono: 'IBM Plex Mono', 'SF Mono', Consolas, monospace;
```